# Three tiers of features under the unified HIPAA configuration

Once a Claude Enterprise organization applies the unified HIPAA configuration, its features fall into three tiers: covered by the Business Associate Agreement (BAA), available but not covered, and not available. Protected health information (PHI) belongs only in the first tier. The authoritative list is the Implementation Guide for HIPAA Entities on the Anthropic Trust Center.

**Covered.** Coverage depends on the BAA version, and chat and Cowork (local mode) require a BAA accepted after December 2, 2025. Chat is covered when HIPAA is enabled, including voice, web search, and Research. Classic projects used in chat are covered. Among artifacts, only legacy ones created in a chat qualify. File creation and code execution qualify when an Owner has them on, excluding network access and external websites.

**Available but not covered.** An Owner can enable these, yet PHI must stay out of them: connectors and MCP servers (GitHub integration included), Ask your org, plugins, desktop extensions, Claude in Chrome, network access from code execution or cloud sessions, external websites, new artifacts, Claude for Microsoft 365, Claude Design, Claude Science, and Computer access. Any beta or research preview feature not marked covered also sits here.

**Not available.** No setting enables web fetch (even in cloud sessions), Cowork in the cloud, Dispatch, Claude Tag, Claude Code Review, Claude Security, self-hosted environments, MCP tunnels, computer use, the built-in browser, "Skip all approvals" mode, the new version of projects (beta), the plugin directory, Channels, Claude Code usage analytics, sharing artifacts outside the organization, session export, or feedback.

Similar names land in different tiers. Web search in chat is covered, while web fetch is unavailable. Computer access is available but uncovered, while computer use is unavailable. Classic projects are covered, while the beta projects are unavailable.